Nurses at a veterinary clinic keep asking Oona what "pt_wt_kg" means. She built the clinic's Model Context Protocol (MCP) server, and that string is the name of an argument in her dosage-notes prompt. Renaming it would disturb the code that relies on it.

Under the MCP 2026-07-28 schema she can keep the name and add a `title` to the `PromptArgument`, the object that describes an argument a prompt accepts. This optional field is intended for UI and end-user contexts and should be easy to read even for people unfamiliar with domain-specific terminology:

```json
{
  "name": "pt_wt_kg",
  "title": "Patient weight in kilograms"
}
```

When no `title` is provided, `name` should be used for display, which explains what the nurses saw. The rule has one exception: for a `Tool`, `annotations.title`, if present, takes precedence over `name`.